**Reconciling Claude spend for people who have left an organization**

Cost attributed to a departed user can still be matched to that person, because the tagged `user_id` remains in the report for reconciliation. The report flags two situations in the same way: an account that was deleted, and a user who no longer belongs to the organization or its associated organizations, whether removed from membership or deprovisioned through the identity provider. Both show `deleted: true` on the `user_actor` object in the Claude API's Get Cost By Dimension endpoint (`GET /v1/organizations/analytics/cost`, in beta).